**Q: Is there a managed setting in Claude Desktop to cap how long telemetry attributes get?**

Yes. Claude Desktop v2.31226.0, released on 2026-10-08, added the managed configuration key `otlpAttrMaxChars`, an integer that sets the telemetry attribute length limit. If you deploy through MDM (device management that pushes a plist or registry values), use `otlpAttrMaxChars` as the key name. For a local configuration file or bootstrap remote configuration, the same setting is `attrMaxChars` inside the `otlp` object:

```json
{
  "otlp": {
    "attrMaxChars": "<integer>"
  }
}
```

Replace the placeholder, quotes included, with your limit as an integer. The key first shipped in v2.31226.0, so check your devices' versions before you rely on it.